**Q: Our compliance feed shows a directory domain being removed and then added again right away. Nobody remembers deleting it. Did something happen to our email domain?**

These events don't concern your email domains. In the Compliance API's `GET /v1/compliance/activities` feed, the `claude_directory_domain_*` types cover domain names that an organization intends to prove it controls, which are kept separate from email domains. `claude_directory_domain_added` logs the addition of a name, `claude_directory_domain_checked` logs a check of whether the organization controls it, and `claude_directory_domain_removed` logs its removal. The pair you saw matches a re-add: when an organization adds a domain again after not proving it in the time allowed, the name is removed and added anew. A removal record is written, and a `claude_directory_domain_added` record for the same name follows just after.